**A colleague told me that memory updates from Claude Managed Agents show up in the Claude Console. True?**

Your colleague is right. When memory is updated in Claude Managed Agents, the update surfaces in the Claude Console as a session event. Anthropic says this lets developers trace what an agent learned and where it came from. The Console view sits alongside the detailed audit log, which tracks all changes to memory and records the agent and session behind each memory. Both belong to the built-in memory layer that Anthropic released in public beta on the Claude Platform so agents can learn from every session.